**Wrong response type coming from a wrapper that looks migrated**

The `anthropic` Python SDK 1.x can end up holding `httpx.Response` objects even though a project's wrapper transport already subclasses the `httpx2` base class. This half-finished conversion produces that result:

```python
import httpx
import httpx2

class TracingTransport(httpx2.BaseTransport):
    def __init__(self):
        self._inner = httpx.HTTPTransport()  # still old httpx
```

The wrapper delegates each request to `self._inner`, which comes from the old library. SDK 1.x is built on `httpx2`, a maintained fork of `httpx`, so the fix is to create the delegate as `httpx2.HTTPTransport()`.